**A loop that deferred every tool**

Code that builds a Claude API request loops over the tools array and stamps `defer_loading: true` on each entry, the tool search tool included. Two things are wrong here. The tool search tool must never be deferred, and a request cannot have all of its tools deferred. Exempting at least one tool from the flag repairs the request, which otherwise fails with `At least one tool must have defer_loading=false`.